Ports 3001 and 5173 are both in use once Anthropic's minimal chat demo for the Claude Agent SDK is running. Port 3001 (http://localhost:3001) serves the backend, while port 5173 belongs to the Vite dev server, and a user visits http://localhost:5173 to reach the app. A single `npm run dev` brings up both, after changing into the project folder and installing dependencies:

```bash
cd simple-chatapp
npm install
npm run dev
```

These steps launch Simple Chat App from the GitHub repository anthropics/claude-agent-sdk-demos.